**A minimal `apt` install in a Claude Code setup script**

Installing a system package for Claude Code cloud sessions takes very little code, since setup scripts run as root on Ubuntu 24.04. Start the cloud environment's setup script with `#!/bin/bash`, and on the next line write `apt update && apt install -y shellcheck`. That script gives new sessions ShellCheck, a tool that they don't include out of the box.